An error message ending in `not a country the search provider supports` means that the `country` inside `user_location`, the setting that gives `web_search` an approximate location in Claude Managed Agents, was refused. It belongs to a group of provider-dependent rejections raised while an agent or a session's tools are being created or updated. A correctly formatted hostname can fail at that point too, if Anthropic's crawler is not permitted to access the domain. The third case is a `timezone` value in `user_location` that is not a valid IANA time zone such as `America/Los_Angeles`.